Before adopting a tool that checks the AI policy against practice, a general counsel at a construction company asks whether it might rewrite the policy without her knowing.

The policy-monitor skill of the `ai-governance-legal` plugin, in Anthropic's claude-for-legal repository, does not update the AI policy itself. It drafts suggested language and flags decisions, and a human reviews and approves every change. The same holds for the use case registry, the list in `~/.claude/plugins/config/claude-for-legal/ai-governance-legal/CLAUDE.md` that records AI use cases as approved, conditional or never. The skill doesn't update the registry automatically. It flags registry gaps and drafts entries for human review before they are added. This matches how the plugin describes all its work: every output is a draft for attorney review, and a lawyer reviews, verifies and decides.